A solar-panel installer keeps its job-tracking agent's configuration in a repository that several regional teams deploy from. An engineer adding Linear access looks for the line where the token goes and finds none.

Claude Managed Agents leaves it out on purpose. An agent connects to outside services through MCP (Model Context Protocol) servers, and each entry in the agent's `mcp_servers` array holds only `type`, `name` and `url`. The array has no auth field, so a reusable agent definition carries no secrets:

```json
{
  "mcp_servers": [
    { "type": "url", "name": "linear", "url": "https://mcp.linear.app/mcp" }
  ]
}
```

The OAuth credentials are stored in a vault, a credential store that Anthropic manages on your behalf. The engineer attaches it through `vault_ids` when creating a session. Hosted MCP servers such as Linear's typically require OAuth bearer tokens, not the service's native API keys.